Polling for results, where the client keeps checking with the Claude API until it can collect them, is how one part of Claude Platform delivers its output. That part also defines dedicated endpoints and a specific format for the requests that it receives. It is the batch API, documented under the name Batch Processing, and a client written for it needs both the submission code and the polling code.